Anthropic's structured outputs guidance for models later than Claude 5.5 contains three points that also hold for Claude Mythos Preview and models numbered 5.5 or lower. The first is the troubleshooting advice to run tools only at `tool_use`. The second is the warning in Strict tool use about when to run tool calls, which applies to all models. The third is the 429 error described under Schema compilation, which likewise applies to all models. The surrounding later-model material doesn't describe the earlier models.